**Teaching Up Versus Making It Easier: The Below Tier in k12-lesson-differentiation**

The math reference of Anthropic's `k12-lesson-differentiation` skill, `references/math.md`, separates two ways of writing for the Below tier, the version of a lesson for students below proficiency level. One teaches up to grade-level work, and the other is "just easier." Rules R2 and R3 in that file require the first.

| Question | Required approach | Rejected approach |
|---|---|---|
| What context do Below-tier students get? (R2) | The same scenario and the same hook as the At and Above tiers, with different supports | Procedural drill, while At and Above get interesting real-world contexts |
| What do scaffolds rest on? (R3) | A named prerequisite | No named prerequisite, only an easier task |
| What does the work look like? (R3) | A visual model surfaces a concept from a prior standard, and students apply that representation to the grade-level problem | Simpler numbers, shorter text or fewer steps |

Keeping engagement intact at the Below tier is described in the file as "both a rigor and equity requirement."

A second contrast, between subjects, explains why R3 insists on a named prerequisite. In English language arts (ELA) or science, the file says, "same objective, different access" is often sufficient. Math learning is compounding, so a student who lacks the prior-grade concept cannot make sense of the current one through scaffolding alone. The prerequisite gap, rather than the current-grade concept, is typically the actual obstacle. For that reason the skill treats prerequisites as non-negotiable in math.